**The routing decision comes ahead of the first event**

A streaming client can see the fallback model named at the start of a Claude API stream with no `fallback` block after it. On such a turn the model was chosen before the stream opened, so there was no handover to mark, and `message_start` already carried the fallback model's name. This happens on later requests of a conversation that fell back earlier, through sticky routing in server-side fallback (beta).